**Decision guide: four judgment calls in a DCF, as the dcf-model skill frames them**

Several inputs in a discounted cash flow valuation depend on the company being valued. The dcf-model skill, which ships in the model-builder agent plugin of Anthropic's anthropics/financial-services repository, gives Claude guidance for each.

**How long should the forecast run?**
- For most analyses, use 5 years, the standard length.
- For a high-growth company with a longer runway, use 7-10 years.
- For a mature, stable business, use 3 years.

**Which terminal growth rate fits?** This is the rate at which cash flow is assumed to grow after the forecast ends.
- A conservative view takes 2.0-2.5%, matching the GDP growth rate.
- A moderate view takes 2.5-3.5%.
- An aggressive view takes 3.5-5.0%, and only market leaders qualify for it.
- In every case the rate should not exceed the risk-free rate or long-term GDP growth.

**Where does an exit multiple come from?** The exit multiple method is the skill's alternative to its preferred perpetuity growth method. It multiplies final year EBITDA by a multiple drawn from industry comparable trading multiples or from precedent transaction multiples. The typical range is 8-15x EBITDA.

**Is the company in net debt or net cash?** Subtract cash and equivalents from total debt. When the result is positive, take it off enterprise value, which reduces equity value. When it is negative, the company holds net cash, which is added to enterprise value and increases equity value.